Getting relevant opt-ins from the readers of a WordPress blog can be approached four ways: an exit-intent popup that appears as a visitor is leaving, a call to action that fits the context, a signup form placed inline, or a lead magnet specific to one URL. In the Claude marketplace plugin WordPress Lead Generation & CRO - Automations.app, the skill that covers these options and compares offers and placements is `wordpress-blog-traffic-lead-capture`.